The pitch-deck skill in Anthropic's financial-services repository lists six MUST requirements and calls them non-negotiable regardless of template. Text must be readable, with sufficient contrast against its background. Tabular data must be actual table objects, not tab-separated text. Pasted charts and tables must fill their designated area. Formatting must be consistent, and all content must stay within the slide edges. Finally, no placeholder formatting may remain: colored instruction boxes are removed, and the main body uses dark text on a light background per the template.